"not measured" is the wording a custom hillclimb results page uses for a cost that could not be computed. The page compares variants of a Claude app tried against an eval round by round, and each variant's row includes cost columns from the hillclimb status table. An uncomputable cost in those columns is never written as `$0`.